**Is the printed CA fingerprint always what the MCP tunnel proxy is serving?**

*We were halfway through swapping certificate authorities on a Claude Enterprise tunnel when we had to run the compromise check. I figured the fingerprint command's output is the complete picture.*

It may be incomplete. The proxy can use an old CA that the fingerprint command doesn't print. Add the old fingerprint from your records to the list of expected CAs when two things are true together. First, a CA replacement failed or isn't finished, or a CA was lost. Second, a proxy might still serve the old server certificate, and proxies on added hosts count. Your half-finished swap meets the first condition, so include the old fingerprint if any proxy could still be on the old certificate.